The AI Fluency Framework was developed in 2023-2024 by two professors: Rick Dakan of Ringling College of Art and Design and Joseph Feller of University College Cork. It grew out of their research on how AI tools like Claude were transforming creative and business processes. Anthropic partnered with Dakan and Feller to develop the Claude Academy course "AI Fluency: Framework and foundations," which is based on their framework.